**Question:** Python SDK, `claude-opus-5-6`, adaptive thinking. How do I print just the answer? Grabbing the first content item feels fragile.

**Answer:** It is fragile: with adaptive thinking Claude decides per request whether to reason, so a response may or may not include thinking blocks. Loop over `response.content` and select by `type`:

```python
import anthropic

client = anthropic.Anthropic()

prompt = "Why might a cache return stale data only after deploys?"

response = client.messages.create(
    model="claude-opus-5-6",
    max_tokens=16000,
    thinking={"type": "adaptive"},
    messages=[{"role": "user", "content": prompt}],
)

for block in response.content:
    if block.type == "text":
        print(block.text)
```

The `thinking` argument enables the feature, and the `block.type == "text"` check prints only text blocks, whatever else the response holds.